**We sell outdoor gear. Someone writes, "four days of camping, two people, modest budget, no idea what to bring." Is that within reach for the Claude for commerce shopping agent?**

Yes, that is the kind of request it plans for. The shopping agent in the open-source Claude for commerce blueprint can assemble a coordinated set of items toward a goal, such as a trip, an event, or a room, and fit the set to a budget. For a single choice like the tent, it searches your catalog, compares finalists, and turns the described need into a shortlist and a recommendation. The shopper sees products, comparisons, plans, order status, and the cart as UI components rendered in the conversation.